**Getting supplier confirmations for sold trips in itinovo**

Code, price, option, cancellation terms and payment dates are the details that can be recorded once a supplier confirms a service for a sold trip in itinovo, the CRM for travel agencies, tour operators and DMCs. Requesting those confirmations, pursuing the suppliers who have not replied and recording what they confirmed is the work of confirm-with-suppliers, a skill in the Claude marketplace plugin itinovo CRM.